# Troubleshooting: figures on the Desktop usage page look low or are missing

Applies to the **Desktop usage** page in the Enterprise Admin Console for Claude Desktop third-party (Desktop 3P) deployments with usage analytics turned on.

**The token total is smaller than what the provider bills.**
Totals on the page leave out cached tokens, and your provider bills those too. Click **Export** to get a CSV file with input, output and cached tokens, plus any estimated cost, for each member who matches the table's search.

**A developer works in the terminal all day but shows few sessions.**
Session and token counts don't include Claude Code outside Claude Desktop. Its settings downloads appear in the **Claude Code in terminals and IDEs** column of the **Team** table and in the CSV file, but its sessions and tokens aren't counted on this page.

**The page shows no cost.**
Switching from **Tokens** to **Cost** is possible when the period's reports include cost estimates. Cost also isn't shown after you click a member's row to see only that member's usage.

**One model has no cost estimate.**
Claude Desktop works out the US dollar estimate on the device, using Anthropic list prices (labeled `list`) or the rates you set under **Models** on the **Connection** page (labeled `managed`). If the app can't match a model ID to a Claude model, as with a gateway alias, there is no estimate. Set a rate for that exact ID.

**A session that ended in a crash looks short.**
The counts are approximate. An app that stops unexpectedly can lose its last few minutes of counts.